Non-technical approvers need to see a modernization plan in business terms. The code-modernization plugin serves them with one short table per persona flow, showing who the persona is, what happens, the legacy modules behind it and the phase that replaces each module. The flows come from the `flows` entry of `topology.json`; when it offers none, 2–3 are derived from the entry points and flagged for SME (subject-matter expert) confirmation. In the brief produced by `modernize-brief`, these tables appear under the heading Business Walkthroughs.